**Troubleshooting: the Anthropic Python SDK emits no OpenTelemetry spans**

*Symptom.* Calls to Claude succeed, but the observability platform shows nothing from the SDK, or the earliest calls are absent.

*Check 1: registration order.* The SDK sends spans through the tracer provider, the OpenTelemetry object that creates spans and forwards them to an exporter, that your application registers. That registration must come ahead of the first call you want traced, so move it to the start of the program. The calls themselves need no edits.

*Check 2: an off switch.* Spans are on by default, but `Anthropic(open_telemetry=False)` disables them for that client, and `ANTHROPIC_OPEN_TELEMETRY=false` in the environment disables them too. The switch is meant for cases such as another library already tracing the SDK, so look for a leftover setting.

*Check 3: take the platform out of the picture.* Run this script, which prints spans locally:

```python
from anthropic import Anthropic
from opentelemetry import trace
from opentelemetry.sdk.trace import TracerProvider
from opentelemetry.sdk.trace.export import ConsoleSpanExporter, SimpleSpanProcessor

provider = TracerProvider()
provider.add_span_processor(SimpleSpanProcessor(ConsoleSpanExporter()))
trace.set_tracer_provider(provider)

Anthropic().messages.create(
    model="claude-opus-5-6",
    max_tokens=1024,
    messages=[{"role": "user", "content": "ping"}],
)
```

Expect exactly one `anthropic.messages.create` span in the console.

*Check 4: the exporter.* If the span prints, the SDK is producing spans. A console exporter only writes to the console. Delivery to an observability platform requires swapping it for an OTLP exporter that points to that platform.